# Choosing between PR Steward, auto-fix and `/steward`

Three Claude Code options work on failing checks and review comments in GitHub pull requests: PR Steward, auto-fix, and the `/steward` command. They differ in whose identity they use and who pays.

| | PR Steward | Auto-fix and `/steward` |
|---|---|---|
| Acts as | The Claude GitHub App | You |
| Usage | Billed to your organization | Counts against your own usage |

Auto-fix and `/steward` run in your own sessions. PR Steward is an agent for a whole team's open pull requests. It pushes commits for review feedback and attempts to fix failing checks and merge conflicts while authors move on to their next change.

**Pick auto-fix or `/steward`** when you want the work done under your identity and on your own usage.

**Pick PR Steward** when the work should come from the Claude GitHub App and the organization should carry the cost. Confirm these points first:

- **Plan.** PR Steward is in public beta and needs a Claude organization on a Team or Enterprise plan.
- **Host.** Repositories must be on github.com or on a connected GitHub Enterprise Server instance on port 443.
- **Exclusions.** An organization can't use PR Steward if it has Zero Data Retention enabled, the HIPAA configuration applied, or customer-managed encryption keys.
- **Cost.** Usage is billed by tokens to the organization's usage credits. PR Steward has no spend limit of its own until someone with an Owner role sets one.

One combination does not work. While PR Steward is watching a pull request, a request to auto-fix that same pull request fails.